# How to Scope Claude's Access in a Claude Tag Workspace

Claude Tag puts Claude in shared team channels, where it works under accounts that an admin provides. These steps follow Anthropic's description of that model, called agent identity.

**1. Define the workspace identity.** An identity is the baseline set of connections and skills that Claude holds everywhere. It is set at the workspace level, and every channel inherits it by default.

**2. Override it per channel where that makes sense.** The engineering channel might be granted GitHub and the data warehouse, while a CRM connection is confined to a single private channel.

**3. Set what goes beyond credentials.** Admins also define:
- repository access, meaning the repos Claude can read and write to;
- connectors, the tools and API keys Claude uses;
- skills and plugins, which are folders of instructions, scripts and resources that Claude loads dynamically for specialized tasks;
- standing instructions, the custom instructions and context for each channel.

**4. Match API keys to channels.** Across an organization, different keys can reach the same service at different permission levels. Claude might hold read-only warehouse access in a general channel and write access in the data team's private one.

**5. Account for network rules.** A credential added to a channel's profile is stored independently, mapped to that channel's identity, and injected at the network boundary at request time. Outbound traffic to any host that an admin hasn't allowed is blocked outright.

**6. Expand in stages.** Anthropic advises starting with a baseline profile in a few channels, reading the audit trail, and extending access where the work justifies it, one deliberate grant at a time. It also says the teams that get the most out of Claude grant generous access from the start and pare it back according to their organization's admin preferences.